**Writing the gateway settings by hand**

Priyamvada runs IT for an architecture firm that hosts a LiteLLM proxy in front of its Claude models. She wants to write the desktop app's settings herself and needs to know which keys point the app at that proxy.

Claude Desktop on third-party (3P) can use an LLM gateway that you host as its inference provider. To configure it by hand, she sets `inferenceProvider` to `gateway`, gives the full URL of the gateway endpoint in `inferenceGatewayBaseUrl`, and supplies credentials with a key such as `inferenceGatewayApiKey`:

```
inferenceProvider: "gateway"
inferenceGatewayBaseUrl: "https://llm-gateway.example.com"
inferenceGatewayApiKey: "<key generated in the gateway>"
```

Sessions in the Claude and Code tabs then send their model requests to the proxy, which forwards them to the provider that serves the Claude models. The gateway must implement the Anthropic Messages API.